**Worked Example: From a Peer Multiple to a $45.00 Share Price**

The initiating-coverage skill in Anthropic's anthropics/financial-services repository (equity-research plugin) includes a valuation reference with an illustrative trading comps calculation, in which a target is valued from the multiples of similar public companies.

Each peer's multiple starts from its stock price, shares outstanding, latest fiscal-year financial statements and Next Twelve Months (NTM) consensus estimates, with historical growth rates gathered as well. Market cap is share price times shares outstanding. Enterprise value (EV) is market cap plus debt, minority interest and preferred, minus cash.

Before choosing a multiple from the comparable company table, the analyst removes outliers, typically those beyond 2 standard deviations, and considers the median over the mean because outliers affect it less. Closer comps can receive more weight, and differences in growth, margins and risk call for adjustment. In the sample table, the median EV/EBITDA (EV over earnings before interest, taxes, depreciation and amortization) is 11.0x.

```
Target Company NTM EBITDA = $500M
Selected EV/EBITDA Multiple = 11.0x
Implied Enterprise Value = $500M × 11.0x = $5,500M

Less: Net Debt = $1,000M
Equity Value = $4,500M

Shares Outstanding = 100M
Implied Price Per Share = $45.00
```

The target's metric times the multiple gives implied EV. Subtracting net debt, defined as total debt less cash and equivalents, leaves equity value, and dividing by the share count gives the price.

A premium or discount may also apply. Higher growth and higher margins support a higher multiple, larger companies typically trade at a premium owing to liquidity, market leaders earn a premium, and developed versus emerging markets is a further factor.